**In Go, an enrollment's `UpdatedAt` hasn't moved, though this person did Claude Academy lessons all week. Stale data?**

The value is probably correct. An Admin API enrollment's `updated_at` (`UpdatedAt` in Go and C#, `updatedAt()` in Java, `updatedAt` in PHP) is the latest of these moments:

- when Claude Academy recorded the enrollment
- when its status or badge last changed
- when the member moved it to your organization

Going through lessons doesn't change the field unless the status changes too. A member who is already `in_progress` can work through lessons for days while the timestamp stays the same. Don't use it to measure activity; an old value doesn't mean that the member stopped studying.